**Q: iTerm2 + Claude Code, no popups. What am I missing?**

Most likely iTerm2's alert forwarding, which you have to enable yourself. Claude Code sends a desktop notification by default when it detects iTerm2, but iTerm2 displays it only once its alert settings are on. The steps are all inside iTerm2:

1. Open **Settings > Profiles > Terminal**.
2. Tick the **Notification Center Alerts** box.
3. Click **Filter Alerts** and enable **Send escape sequence-generated alerts**.

The third step is easy to overlook because it sits behind a button. Should the popups still stay away afterward, check that iTerm2 has notification permission in your OS settings, and enable passthrough if Claude Code runs inside tmux.